**Q: How long does the proxy's server cert last on a Docker Compose MCP tunnel (Claude Enterprise), and what renews it?**

It lasts 90 days. With the setup token option or your own CA, the setup component's `renew-cert` command renews it once 30 days or less remain, which is the `720h` in the command. Substitute your deployment directory's path:

```bash
cd /path/to/mcp-tunnel && docker compose run --rm -T setup renew-cert --output=dir:/data --renew-before=720h
```

Run it once by hand as a test before scheduling it daily. On a new install, the log shows `server certificate not yet due for renewal; skipping`, which is the expected result. Deployments that use their own server certificate have no setup component and renew the certificate themselves.